Input that is not text can still go to an agent. When a developer needs a Claude Managed Agents session (beta) to handle non-text content, the file can be mounted in the sandbox as it is, and the agent works on it using tools suited to the data. This is the platform's support for binary files, one of several example categories under the general rule that agents can work with any file type.